# Questions and answers: is the grader wrong, or the plugin?

In `claude plugin eval` (Claude Code v2.1.269 or later), a grader is a pass/fail check on a run. A failing grader sometimes reveals a flaw in the plugin and sometimes a flaw in the check.

**My `tool_used: Skill` grader fails and `Δ` is about zero. Is the suite broken?**

If the plugin did load, probably not. `Δ` compares runs with the plugin against runs without it, and this combination is usually a real finding: the wording of the prompt doesn't trigger the skill's `description`. Edit the description and re-run the suite unchanged.

**Claude clearly updated `README.md`. Why does `file_exists` fail?**

That grader sees only files created during the run. A file that came from the scaffold, or that Claude merely edited, doesn't count. Use a `tool_used` grader on `Edit`, or grade the contents with `{ source: file, path: README.md }` as the `target` or `focus`.

**I can see the text in the trace. Why doesn't my `regex` grader match it?**

There are three things to check:

1. The `target`. Its default is `last_message`, so the trace is searched only when you set `target: trace`.
2. The escaping. A trace is JSON per line, so the text `"done"` inside a message appears there as `\"done\"`.
3. The syntax. Regexes are JavaScript, and inline `(?i)` isn't supported. Write `flags: i` for case-insensitive matching.

**Which of these call for changing the plugin?**

Only the first does. The `file_exists` and `regex` problems are fixed in the grader's configuration, and the plugin can stay as it is.